A CAD administrator at a fabrication plant wants to know what an assistant would actually do inside the company's Fusion files while helping to price a job, and whether anyone could trace where a modelled feature came from.

Step 7, the design step of the `rfq-to-quote` skill in Anthropic's Claude for Manufacturing plugin, sets this out. Claude is told to read `reference/design-step.md` before the first CAD call. It then builds an internal estimating model for each line of the inquiry in a new Autodesk Fusion document, with every feature citing its source. A document-integrity check runs before and after. The step's output is a geometry estimate, emitted per `../../shared/contracts/geometry-estimate.md` with this status:

```
approval.status: draft
```

The estimator then confirms the design at Gate 3, step 8, before any hour or price is computed from it.